# How to authenticate to the Tunnels REST API

The Tunnels API is the REST interface for managing MCP tunnels on Claude Platform. Follow these steps before writing the first request.

**1. Get access.** MCP tunnels on Claude Platform are in research preview, and you need to request access at https://claude.com/form/mcp-tunnels.

**2. Confirm the product.** The token and headers described here belong to Claude Platform. A tunnel in Claude Enterprise uses tunnel credentials of its own.

**3. Obtain a token.** Use Workload Identity Federation (WIF) to obtain an access token that carries the `workspace:manage_tunnels` scope. Every MCP tunnels endpoint demands this token. An Admin API key is not an alternative, because these endpoints do not accept one.

**4. Attach three headers to each request.**

```http
Authorization: Bearer <token>
anthropic-version: 2026-10-21
anthropic-beta: mcp-tunnels-2026-06-22
```

In the first line, `<token>` is the WIF-exchanged token from step 3. The two dated values are different and are easy to swap: the API version is `2026-10-21`, while the beta identifier ends in `2026-06-22`. All three headers are required on every call, whichever operation it performs, so a shared client wrapper is a convenient place to set them.

**5. Send requests under `/v1/tunnels`.** The API at that path handles three groups of tasks:

- Tunnels can be created, listed and archived.
- CA certificates can be registered.
- The tunnel token can be revealed or rotated.

Note that two tokens are involved. The WIF-exchanged access token authenticates your calls to the API, whereas the tunnel token is something that the API reveals or rotates.